**Question:** What does a definition of the web fetch tool look like in the Claude API, and what can I configure on it?

**Answer:** In the beta Messages endpoint (`POST /v1/messages`), the web fetch tool version `web_fetch_20250910` needs just a type and a name:

```json
{"type": "web_fetch_20250910", "name": "web_fetch"}
```

The name `web_fetch` is how the model calls the tool and how it appears in `tool_use` blocks. Ten further fields are available, all optional: `allowed_callers`, `allowed_domains`, `blocked_domains`, `cache_control`, `citations`, `defer_loading`, `max_content_tokens`, `max_uses`, `strict` and `url_sources`. Among these, `allowed_domains` and `blocked_domains` list domains to allow or block, `max_content_tokens` sets an approximate cap on tokens from page text, and `url_sources` chooses which sources supply fetchable URLs.